A principal at a buyout shop dreads the cleanup stage of modeling: adding a downside case late, locking header rows and recoloring cells before partners see the file. He would prefer to get all of that in the first version.

A prompt asking Claude for an Excel investment model can name both the analysis and the formatting. On the analysis side, it can request base, upside and downside scenarios, sensitivity analysis on growth and exit multiple, a risk assessment, and a comps table (comparable public companies and where they trade).

Formatting goes in the same request. Claude Academy's "Build financial models" example ends this way:

```
Use sophisticated private equity formatting with premium visual quality, an intentional color scheme, working formulas, frozen panes, and conditional formatting.
```

That example also aims the risk assessment at one issue, customer concentration.